**The Levels of Anthropic's Prompt Engineering Interactive Tutorial Compared**

Anthropic's Prompt Engineering Interactive Tutorial, found in the anthropics/courses GitHub repository, groups its nine chapters into Beginner, Intermediate and Advanced levels and adds an appendix at the end.

| Part | Chapters | Topics |
|---|---|---|
| Beginner | 1, 2, 3 | Basic Prompt Structure; Being Clear and Direct; Assigning Roles |
| Intermediate | 4, 5, 6, 7 | Separating Data from Instructions; Formatting Output & Speaking for Claude; Precognition (Thinking Step by Step); Using Examples |
| Advanced | 8, 9 | Avoiding Hallucinations; Building Complex Prompts (Industry Use Cases) |
| Appendix | unnumbered | Chaining Prompts; Tool Use; Search & Retrieval |

The levels differ in length. The Intermediate level has the most chapters, four in all, running from Separating Data from Instructions in Chapter 4 to Using Examples in Chapter 7. Its Chapter 6 uses the word "Precognition" for thinking step by step, and its Chapter 5 treats output formatting together with speaking for Claude.

Three chapters sit at the Beginner level, which opens with prompt structure, continues with clarity and directness, and ends with role assignment. Only two numbered chapters are marked Advanced: Chapter 8 on avoiding hallucinations and Chapter 9 on building complex prompts for industry use cases.

The appendix, titled "Beyond Standard Prompting", stands outside the chapter numbering and is described as containing even more advanced methods. It takes up three subjects, namely chaining prompts, tool use, and search and retrieval.